A purchasing manager at an outdoor gear retailer is planning a reorder and needs to know how much each item earned over the last three months, both in store and online.

The QuickBooks report traps file in Anthropic's Small Business plugin rules out one obvious route. Because `qbo_accounting_get_sales_by_product_summary` discards `startDate` and `endDate` and always returns year-to-date, skills must never present it as covering a period, and must never report period-over-period product growth from it. Its figures are to be labelled with the `period` value read from the payload, such as `"This Year"`.

When a skill needs product revenue for a window, as in a quarterly review, a reorder cycle or a price check, it is to draw on data that honours dates: the invoice list, or Shopify's sales dataset for the online slice. It must also say which one was used.